A staff trainer at a logistics company is preparing a lunchtime talk on working with AI. He remembers that Anthropic's approach has four parts that all begin with the same letter, but he has only managed to write down two of them.

He is thinking of the 4D framework for AI Fluency, taught in Claude Academy. Its four Ds are:

- Delegation
- Description
- Discernment
- Diligence

To fill out his slides, the trainer can go to Claude Academy's "Collaborating with AI" collection and open "AI Fluency: Framework and foundations", which teaches collaboration with AI using these four Ds. "The 4 Ds of AI Fluency — Behavioral Indicators", in the same collection, lists the related behaviors.